Imagine an agent in Claude Managed Agents asking for `tickets:read` on `https://mcp.example.com/mcp`. Your authorization server has two questions to settle: may this customer use that MCP server, and may this caller have that permission? If no permission was named, the second question is about your default scope. In a workload authorization grant request (beta, available by request), the values to test come from the `resource` and `scope` parameters.